The Planning phase is the first of five phases in the process of the example deployment-orchestrator agent, found in the sample `enterprise-devops` plugin in Anthropic's plugin-structure skill. During it the agent analyzes deployment requirements, identifies service dependencies, generates a deployment plan and calculates a rollback strategy. Because Planning precedes Validation and Execution, the rollback strategy exists before any service is deployed.